**I saw `handle_item()` called with empty parentheses inside a container launched by `ant beta:worker poll --on-work`. How does it know which session to serve?**

It falls back to environment variables. `EnvironmentWorker.handle_item()` services one already-claimed work item for a self-hosted Claude Managed Agents environment, and it resolves whatever you don't pass as follows:

- The IDs come from `ANTHROPIC_WORK_ID`, `ANTHROPIC_ENVIRONMENT_ID` and `ANTHROPIC_SESSION_ID`.
- The key comes first from the worker's own `environment_key`, and then from `ANTHROPIC_ENVIRONMENT_KEY`.
- The per-session secret comes from `ANTHROPIC_WORK_SECRET`.

Those fallbacks are why no arguments are needed inside an `ant beta:worker poll --on-work` container. Mind the order for the key: a value set on the worker takes priority over the environment variable.